The comparison matrix template in the competitive-brief skill of Anthropic's product-management plugin is a table with a column for Capability Area, one for Our Product and one for each competitor. Individual features sit as rows under their capability area, and each cell holds a rating such as Strong, Adequate, Weak or Absent:

```
| Capability Area | Our Product | Competitor A | Competitor B |
|---|---|---|---|
| [Area 1] | | | |
|   [Feature 1] | Strong | Adequate | Absent |
|   [Feature 2] | Adequate | Strong | Weak |
| [Area 2] | | | |
|   [Feature 3] | Strong | Strong | Adequate |
```